The Admin keys page at `platform.claude.com/keys/admin-keys` is where a person with the admin role in a Claude Console organization creates a Console Admin API key. Click **Create admin key**, name the key, select a key expiration, and click **Add**. Check one thing beforehand: a key created while the Safety Cases API is available to the organization can also read and respond to the organization's Safety Cases. This access can't be left out, so limit who can create and hold a key.